Picture a shell where a Claude Console administrator has just finished editing service accounts with a bearer token in `ANTHROPIC_AUTH_TOKEN`, then runs a script that sends a message to Claude using that same token. The Messages API won't accept it if `org:admin` is the token's sole scope. A token of that kind is for Anthropic's Admin API, which manages the organization itself, so message traffic needs a different credential.